`Diff is too large for ultrareview` is the refusal that Claude Code's `/code-review ultra` command and `claude ultrareview` subcommand give when a change exceeds the size limits for an ultrareview, a review that runs in a cloud session. The measured diff is the one between your branch and the base branch, and it includes uncommitted and staged changes. The refusal comes before the cloud session starts. It doesn't use a free run, and it doesn't bill usage credits.